`BetaManagedAgentsWebFetchURLSourceAll` and `BetaManagedAgentsWebFetchURLSourceNone` are two objects in the Claude Managed Agents beta API that describe a URL source for the `web_fetch` tool. The first means every URL from that source may be fetched, and it is the default. The second means the source contributes no URLs that may be fetched. They are shown here in that order:

```json
{"type": "all"}
{"type": "none"}
```

`BetaManagedAgentsWebFetchURLSourceUserInput`, which covers URLs in the text of user messages, is one of these two objects.